**Q: New here. I have a salary negotiation coming up and I'm also studying a second language. Can I rehearse out loud with Claude?**

Yes, both are good uses of voice mode, the feature where you speak to Claude and it speaks back. For the negotiation, ask Claude to play the other side and to throw you follow-up questions you didn't prepare for. The same approach works for an interview or a hard conversation you're dreading.

For language study, you can hear how something is pronounced and then try it yourself in a real back-and-forth. Voice mode works in many languages beyond English, which are in beta. Claude doesn't detect your language automatically, so pick it in settings or prompt Claude to switch.